**I want to choose which model takes over after a refusal, but `Fallbacks = [new("claude-opus-4-8")]` on my request won't compile. What's the correct C#?**

A bare collection expression doesn't compile for the request's `Fallbacks` property in the Anthropic C# SDK. Wrap the list in `new(...)`:

```csharp
Fallbacks = new([new("claude-opus-4-8")]),
Betas = ["server-side-fallback-2026-07-01"],
```

This is the array form of server-side refusal fallback, where you name the fallback models explicitly. It goes on a `client.Beta.Messages` call and takes the same `server-side-fallback-2026-07-01` beta as the `"default"` form, written `new Default()`. Both forms are documented only for the Claude API and Claude Models on Google Cloud (Anthropic managed). Requests to `claude-sonnet-5-5` and `claude-sonnet-5-6` are limited in which models they may name, and `claude-opus-4-8` is not allowed for them.